**Every time I end a workflow run, the same session seems to start a new one. What am I missing on self-hosted Claude Managed Agents?**

Ending runs doesn't stop the session's agent, which can start another run of dynamic workflows (beta) afterward. To end the session's workflow activity for good, work in this order:

1. End its runs with the server's `sched` command, using `end-run <session-id> --all` in place of `runs`. Ended runs can't be resumed.
2. Save any files from the session that you need.
3. Archive the session.

Archiving is the step that prevents a new run, and the files should be saved before you do it.